A protocol deviation, as defined in the customizable example text of the template in Anthropic's clinical-trial-protocol skill, is any noncompliance with the clinical trial protocol, International Conference on Harmonisation Good Clinical Practice (ICH GCP), or Manual of Procedures (MOP) requirements. The noncompliance may be on the part of the participant, the investigator or the study site staff. When deviations occur, the site is to develop corrective actions and implement them promptly.